A participant tells a sub-investigator, "I'm done with this," and he realizes the sentence could mean two things. Anthropic's clinical-trial-protocol skill in anthropics/healthcare separates them in protocol Section 7.2. In partial withdrawal of consent, the participant withdraws from the intervention but continues follow-up visits. In complete withdrawal, no further data are collected. The protocol should also clarify, per the informed consent, whether previously collected data may be used. The sub-investigator therefore needs to learn which kind the participant means.

Section 7.2 also addresses a participant's death. The date and cause are documented, with a death certificate or medical records obtained if possible. All deaths are reported as serious adverse events (SAEs), and survival follow-up continues for the other participants. Protocols generated by the skill are preliminary and do not substitute for legal review.